`browser.toolsetName` (TypeScript) and `browser.toolset_name` (Python) expose the toolset name of a driver in the Anthropic SDKs' beta browser toolset. A loop that runs without the tool runner uses the value as a filter on `response.content`, the blocks of Claude's reply:

```python
calls = [
    block
    for block in response.content
    if block.type == "tool_use" and block.toolset_name == browser.toolset_name
]
```

Only `tool_use` blocks whose `toolset_name` field equals the driver's name end up in `calls`. The field on the block is spelled `toolset_name` in both languages.